Freya builds an inventory assistant for a chain of bike shops. When the stock lookup fails, her `catch` block never fires, and her Kotlin code passes the failure text along marked as an ordinary result.

This is how tool failures work in a Kotlin client for the Model Context Protocol (MCP). A failing tool does not throw from `callTool`. It returns a `CallToolResult` with the `isError` flag set. Freya should check `result.isError` on every tool result and forward the flag to Claude by calling `isError(true)` on the Anthropic SDK's `ToolResultBlockParam` builder. Passing the flag on lets Claude read the message and try something else.

```kotlin
val result = mcp.callTool(
    name = toolUse.name(),
    arguments = toolArgs ?: emptyMap(),
)

ContentBlockParam.ofToolResult(
    ToolResultBlockParam.builder()
        .toolUseId(toolUse.id())
        .content(result.content.filterIsInstance<TextContent>().joinToString("\n") { it.text })
        .apply { if (result.isError == true) isError(true) }
        .build(),
)
```